**Q: In the portfolio-rebalance-review skill, what counts as the advisor agreeing to save a portfolio?**

The portfolio-rebalance-review skill, part of Anthropic's Claude for Financial Advisors plugin, runs its Step 2b analytics on a portfolio saved in an analytics platform such as BlackRock Advisor Center. Agreement to that save must be the advisor's own words in the current conversation. Five forms qualify:

- a yes to Claude's save request
- picking the new-save option when asked which saved portfolio to analyze
- accepting the current-against-proposed comparison offered in Step 6, the review's final step
- agreement given the same way in the `/pre-meeting` skill earlier in that conversation
- saying it unprompted, for example "save whatever Advisor Center needs"